An entry stored at block 15 is invisible to a search that starts at block 35, since Claude prompt caching checks no more than 20 positions per breakpoint. It becomes reachable again when the Messages API request starts another search closer to it. Timing matters, though: a search never finds an entry that no prior request wrote, so the additional marker should be in place from the beginning of the conversation. That marker is a second `cache_control` breakpoint, which has a separate 20-block lookback window.